**Getting dashboard rows to link to their packets**

A provider row on the fraud-screening dashboard gets a link to that provider's referral packet only when the packet file is already on disk. Building the dashboard first would leave the rows unlinked. For that reason the fraud-detection skill in Anthropic's anthropics/healthcare repository instructs Claude to run `render-packet.js --all` before `render-dashboard.js`, and to finish with `render-xlsx.js`. Step 3, named in the placeholder below, is the step that creates the run directory.

```bash
export FRAUD_OUT_DIR="<abs path from step 3>"
node "${CLAUDE_PLUGIN_ROOT}/skills/fraud-detection/scripts/render-packet.js" --all
node "${CLAUDE_PLUGIN_ROOT}/skills/fraud-detection/scripts/render-dashboard.js"
node "${CLAUDE_PLUGIN_ROOT}/skills/fraud-detection/scripts/render-xlsx.js"
```